Fallback credit lets a refused Claude request be retried on another model at cache read prices when the retry sends the refusal's token. Its status is beta on every platform that offers it: the Claude API, Amazon Bedrock, Amazon Bedrock (bedrock-runtime), Claude Platform on AWS, Claude Models on Google Cloud (Anthropic managed), Claude Models on Google Cloud (Google managed), and Microsoft Foundry. The beta header is `fallback-credit-2026-07-01`.